**Filtering Claude Code hooks by tool arguments**

A hook matcher on a tool event sees the tool name, so it cannot single out TypeScript edits or git commands. Filtering on name and arguments at once is done per handler, with a permission rule in the `if` field. Write `"Edit(*.ts)"` to limit the handler to TypeScript files, or `"Bash(git *)"` to trigger it whenever some subcommand in the Bash input fits `git *`.

```json
{
  "hooks": {
    "PostToolUse": [
      {
        "matcher": "Edit",
        "hooks": [
          {
            "type": "command",
            "if": "Edit(*.ts)",
            "command": "/path/to/lint-check.sh"
          }
        ]
      }
    ]
  }
}
```